# Worked Example: A Preferences Store, from Request to Response

A developer wants a Managed Agents memory store, a named container for agent memories, to hold user preferences. Using the Claude API beta on Amazon Bedrock, she sends a SigV4-signed curl request:

```bash
curl https://bedrock.$AWS_REGION.amazonaws.com/anthropic/v1/memory_stores \
    -H 'Content-Type: application/json' \
    -H 'anthropic-version: 2026-10-21' \
    -H 'anthropic-beta: managed-agents-2026-04-01' \
    --aws-sigv4 "aws:amz:$AWS_REGION:bedrock" \
    --user "$AWS_ACCESS_KEY_ID:$AWS_SECRET_ACCESS_KEY" \
    -H "x-amz-security-token: $AWS_SESSION_TOKEN" \
    -d '{
          "name": "User Preferences",
          "description": "Per-user preferences and project context."
        }'
```

She includes a `description` even though it is optional, because the agent is shown that text in sessions that attach the store. Her single sentence says what the store contains and sits far below the 1,024-character ceiling.

The 200 response is a `BetaManagedAgentsBedrockMemoryStore` object:

```json
{
  "id": "memstore_01Wf3kQ8tZxB2mVr7HcJ4aNd",
  "archived_at": null,
  "backend": {"type": "managed"},
  "created_at": "2026-03-15T10:00:00Z",
  "created_by": {
    "arn": "arn:aws:iam::111122223333:role/ExampleRole",
    "role_id": "AROAEXAMPLEID",
    "type": "role_actor"
  },
  "description": "Per-user preferences and project context.",
  "metadata": {},
  "name": "User Preferences",
  "resource_arn": null,
  "type": "memory_store",
  "updated_at": "2026-03-15T10:00:00Z"
}
```

Eleven fields came back from a request that sent two. The `name` and `description` echo her input, while `type`, `id`, `backend`, `metadata`, `resource_arn`, `created_by` and the timestamps `created_at`, `updated_at` and `archived_at` complete the object.

Here `created_by` names the IAM role that made the call, giving its `arn` and `role_id` under the type `"role_actor"`. On a store with no recorded creator, the field is null. Had she left out the description, the response would have held `"description": ""`, an empty string.